`ANTHROPIC_DEFAULT_{OPUS,SONNET,HAIKU}_MODEL_SUPPORTS` is a family of environment variables added in Claude Code 2.1.84. They override effort and thinking capability detection for pinned default models on the third-party providers Bedrock, Vertex and Foundry. The release also added `_MODEL_NAME` and `_DESCRIPTION` variants, which customize the label shown in the `/model` picker.

```
ANTHROPIC_DEFAULT_OPUS_MODEL_SUPPORTS
ANTHROPIC_DEFAULT_SONNET_MODEL_SUPPORTS
ANTHROPIC_DEFAULT_HAIKU_MODEL_SUPPORTS
```